**Q: How long a range can I pull with hourly or per-minute buckets if claude.ai Project is my only grouping?**

On the Claude API's beta endpoint `GET /v1/organizations/analytics/usage`, when you group only by `claude_project_id`, only by Project tags, or by both, the range may span at most 3 days with `time_bucket_width` set to `1h`, and at most 6 hours with `1m`.

```
GET /v1/organizations/analytics/usage?starting_at=2026-03-01T00:00:00Z&ending_at=2026-03-04T00:00:00Z&time_bucket_width=1h&group_by[]=claude_project_id
```

A parent organization's API key has tighter rules. It can group by `claude_project_id` only with daily buckets (`1d`) or no buckets, and it can't group by a Project tag at all. The `claude_project_id` dimension is for Claude Enterprise organizations only, and `ending_at` is required whenever `time_bucket_width` is set.